Sorting by timestamp seemed a safe way for a laundromat chain's chat app to assemble history. A customer's "never mind, which dryer is free?" then arrives while a washer lookup is running and lands between Claude's request and its result. The Claude API answers: "tool_use ids were found without tool_result blocks immediately after".

That error is the signal to check how tool results are formatted. The user message with the `tool_result` blocks has to come directly after the assistant message containing the matching `tool_use` blocks, and no message may sit between them. The app should keep each such pair adjacent and place the customer's new message afterward.

Async tools, which answer a slow call before it finishes, have a narrower version of the rule. Only a call's first `tool_result` must follow immediately, and later blocks for that call go in later messages.